A code-review bot retries refused requests on another model, and its logs show retries billed at the normal price with three different reason strings. The maintainer wants to fix each one automatically.

Those strings are `reason` values in `usage.fallback_credit`, the outcome object of the Claude API's fallback credit beta (`fallback-credit-2026-07-01`). A refusal's token lasts 5 minutes, and within that time these three are fixed by editing the retry body:

- **`body_mismatch`:** a field, message, or beta differs from the refused request. Restore it, or leave out the assistant message that the retry added.
- **`variant_fields_present`:** the fallback model doesn't accept some settings. Delete the fields named in `remove_to_redeem`.
- **`continuation_only`:** server tools ran, yet the retry didn't continue the response. Add the refused `content`.

The bot can switch on `reason`, make the matching edit, and resend before the token expires.